**`FORCE_AUTOUPDATE_PLUGINS`**

`FORCE_AUTOUPDATE_PLUGINS` is a Claude Code environment variable that allows plugins to update automatically even when the main auto-updater is disabled. It was added in version 2.1.2, released on January 9, 2026. The variable concerns plugin autoupdate, and it matters in setups where the main auto-updater has been switched off.

```
FORCE_AUTOUPDATE_PLUGINS
```